Anthropic's article "What are the key benefits of transitioning to agentic coding for software development?" makes four claims about code quality for teams that implement agentic coding, the practice of having AI agents such as Claude Code execute entire development tasks autonomously. It says those teams will see fewer production incidents, reduced technical debt accumulation, faster debugging when issues occur, and more maintainable codebases. The article describes the agents as quality gatekeepers that ensure standards are met consistently, regardless of deadline pressure or an individual developer's experience level.